The `caller` field appears on the tool-use blocks of the computer toolset in the Claude Messages API, for example on `ComputerScreenshotToolUseBlock` and `ComputerScrollToolUseBlock`. Its type is `ToolUseCaller`. It identifies the party that invoked the tool call, which is either the model directly or a server tool acting on the model's behalf.

```
caller: ToolUseCaller
```